**Q: If I just swap the model ID from Opus 4.8 to Opus 5.5 and leave my old prompts alone, does my bill change at all?**

In one test that Anthropic published, the swap alone lowered cost. Lance Martin's article "Reducing cost and improving performance with Claude Platform" (September 8, 2026, later updated for Opus 5.5) described a customer support benchmark with six legacy prompts, each carrying one planted prompting anti-pattern. Moving those prompts from Opus 4.8 to Opus 5.5 with only the model ID changed reduced cost by around 18%, averaged across the six. Anthropic attributed the drop to pricing: Opus 5.5's input tokens and prompt cache reads (reading back the saved state of an already processed prompt prefix) are cheaper than Opus 4.8's. That figure comes from this particular benchmark.